**Decision Guide: Matching a Data Need to the Coupler.io Listing for Claude**

Coupler.io's entry in the Claude marketplace describes several features for analyzing data with Claude. The cases below pair a common situation with what the listing says about it. Each feature is reported as the listing's own claim.

**If the person asking questions does not write SQL or code.** The listing says that neither SQL nor coding skill is needed. Users connect to hundreds of data flows and dashboards and put their questions in natural language, phrased as they would be for a colleague.

**If the answer depends on more than one source.** Under the heading "Blend data across sources," the listing states that data from multiple sources can be combined and that the user can interact with the result directly in the AI chat. It adds that users can analyze, explore and automate insights directly in Claude.

**If reports have to reflect recent data.** Coupler.io refreshes data according to a schedule that the user sets up, the listing says. Because the data stays fresh in this way, Claude can supply reports and insights on demand, at whatever moment they are wanted.

**If the dataset is large.** A context window is the amount of material a language model can take in at one time. The listing claims that the Coupler.io MCP (Model Context Protocol) integration lets Claude handle large datasets "without limits," so that users receive complete insights without context window restrictions.